# Claude for M365: Claude account sign-in compared with a third-party platform deployment

Two questions have different answers depending on how the add-in connects. A third-party platform deployment points the add-in at your own cloud or gateway, and the category includes deployments managed from the Enterprise Admin Console.

## Can an administrator turn off usage events and error reports?

**With a Claude account sign-in**, partly. The organization setting that turns off third-party analytics stops error reports and most usage events once the add-in has loaded the organization's settings. These items continue:

- A small set of usage events, free of conversation content, file contents and file names.
- Sentry session records sent before the settings load. They count sessions and crashes, can contain the user's account ID, and go with the browser's user agent string.
- Feature-flag requests, and the feature variants sent directly to Anthropic.
- The identifiers on model requests.
- Traces, logs and metrics sent to Anthropic, with crash log records as the exception.

**In a third-party platform deployment**, no add-in setting stops either kind of data. The administrator can block the Sentry host named in the network allowlist, though crash reports to Anthropic still go out.

## How does a user keep uploaded skills through a storage reset?

A Microsoft 365 update on Windows can open the add-in on empty storage, which takes uploaded skills out of the list.

| Connection | What the user does |
| - | - |
| claude.ai with a Claude account | In the **Skills** menu, hover over the uploaded skill and click the cloud icon, **Save to claude.ai** |
| Third-party platform deployment, or Claude for Government | No cloud icon exists. Keep each skill's original file, and copy drafted or edited skill text from **Edit skill** |